Civitatis is a plugin listed in the Claude marketplace for finding and booking things to do while traveling. It lets travelers search, plan and book guided tours, day trips and activities in destinations worldwide. Its marketplace listing sums up the plugin in one line: "Search, plan, and book tours and activities worldwide with Civitatis."